Message queuing arrived in Claude Code 0.2.75: while Claude is working, the user can hit Enter to queue up additional messages. A related ability followed in version 0.2.108 of Anthropic's terminal coding tool, which let users send messages to Claude as it works in order to steer it in real time.